**Moving between controls inside a mod's pane**

Inside a pane drawn by a Claude Code mod, Tab focuses the next control, Shift+Tab focuses the previous one, Enter presses or submits the focused control, and Escape returns focus to the prompt. These keys behave as they do in the band above the prompt because the `Pane` context maps them to the band's above-prompt actions. When customizing keys for a pane's input fields or selects in `~/.claude/keybindings.json`, note that those controls use two contexts shared with the band: `AbovePromptInput` for input fields and `AbovePromptSelect` for selects.